**Our runbook says "rotate the token" for every HTTP error from the tunnel client on our Claude Enterprise MCP tunnel. Anything wrong with that?**

It's wrong for three messages in the tunnel client's log, where a new token doesn't help: `HTTP 403 Forbidden`, `HTTP 503 Service Unavailable` and `authentication service unavailable`.

For `HTTP 403 Forbidden`, check each restriction that your organization uses, such as the IP allowlist or a Tenant Restrictions list on a forward proxy. For `HTTP 503 Service Unavailable` or `authentication service unavailable`, wait for the tunnel client to retry. Replacing the connect token belongs under a different message in your runbook, `HTTP 401 Unauthorized`, after you check the token's status on the tunnel's page.